If Claude Code won't start after a move from Claude Console to Claude Enterprise and says that `ANTHROPIC_API_KEY`, `ANTHROPIC_AUTH_TOKEN` or `apiKeyHelper` must be removed, the refusal is intended. It replaces a quieter failure, in which the old credential takes precedence over the Enterprise login and the Console organization goes on being billed unnoticed. The developer should remove the leftover credential. The loud behavior appears when IT has pinned login to the Enterprise organization's UUID through the managed setting `forceLoginOrgUUID`.